# Questions and answers: Fable and Mythos models, structured outputs and data retention

**What do structured outputs do?**
On Claude Platform, they make the model's response follow a JSON schema that the application provides in its request.

**Which Fable models can use them?**
Three IDs are supported: `claude-fable-5`, `claude-fable-5-1` and `claude-fable-5-2`.

**And the Mythos family?**
Mythos has four supported IDs. They are `claude-mythos-5`, `claude-mythos-5-1`, `claude-mythos-5-2` and `claude-mythos-preview`.

**Are structured outputs eligible for zero data retention?**
Eligibility for zero data retention, abbreviated ZDR, is qualified, and restrictions apply to Covered Models. Under the terms, neither the prompt that an application sends nor the output that Claude returns is stored.

**Is anything kept at all?**
One item is. The JSON schema is cached, and it stays cached for at most 24 hours after it was last used.

**Our agent sets `strict: true` on its tools instead. Do different terms apply?**
The terms are identical. Setting `strict: true` on a tool is called strict tool use, and it relies on the grammar pipeline that structured outputs also use. The ZDR terms for structured outputs therefore extend to it: caching is limited to the JSON schema, the window is up to 24 hours since last use, prompts and outputs go unstored, and the restrictions for Covered Models still hold.